A HIPAA-ready organization is what to ask your Anthropic account team about when you want to use protected health information (PHI) with a Claude model that requires 30-day data retention. It's a separate organization from the one you already have. Asking isn't enough to begin: don't send any PHI until the account team confirms that the organization is ready.